A bootcamp instructor had tuned the way her coding assistant phrases its replies for students. She then read an old forum post saying the feature was being retired, and she is unsure whether to rebuild her setup.

The feature is output styles in Anthropic's Claude Code, and the post told half the story. Claude Code 2.0.30 did deprecate output styles. It asked users to review the options in `/output-style` and to use one of these instead:

```
--system-prompt-file
--system-prompt
--append-system-prompt
```

CLAUDE.md and plugins were the other two alternatives named. Two versions later, Claude Code 2.0.32 un-deprecated output styles based on community feedback, so the notice she read was reversed. Development continued afterward: 2.0.37 added a `keep-coding-instructions` frontmatter option, and 2.0.41 let plugins share and install output styles.